A bookkeeper at a small crypto fund uses Claude Code and wants one screen that lists every wallet whose books need reconciling. She has installed the TRES Finance plugin, the official plugin from TRES Finance for Claude Code, which covers blockchain accounting workflows, ledger management and transaction analysis. The plugin is listed in the GitHub repository anthropics/claude-plugins-community.

The skill she needs is tres-recon-gaps, which handles reconciliation gap resolution. Its output is a standalone HTML dashboard whose page title reads "Reconciliation Gaps". The dashboard groups gaps by asset and lists each one in a table row with its wallet, platform, fiat gap and token gap. From any row she can copy a ready-made prompt and paste it into the Claude chat to resolve that gap.